**`BetaServiceAccount` object**

`BetaServiceAccount` is the object that the Claude API's beta Get Service Account endpoint returns. It describes one service account, which is a named non-human identity within the caller's organization. The object comes back from `GET /v1/organizations/service_accounts/{service_account_id}` for the `svac_...` ID given in the path. Calling that route requires an OAuth access token with the `org:admin` scope, and Admin API keys are not accepted.